Claude Desktop may read its update feed from `releases.claude.com` even though nobody turned on a setting for it. This happens when the device's MDM (mobile device management) profile points `bootstrapUrl` at a `config.claude.com` URL with `bootstrapEnabled` left on. Older versions of the app do not switch hosts this way and need the explicit setting before they look for the feed there. For that reason, an administrator with this bootstrap setup should enable the boolean key `updateViaUpdatesHost` anyway.